**Q: I'm new to this. Can I reuse the Amplitude secret key another of our tools already has for Claude Tag? I can't find its value anywhere in Amplitude.**

You can't find it because Amplitude displays a secret key's value a single time and cannot show it again. Generate a fresh secret key for the Claude Tag Amplitude connector, which is the recommended approach anyway. A key dedicated to this connector, with a name that identifies Claude, can be rotated or revoked without affecting the keys your other tools depend on.

Generating keys takes the Manager or Admin role in Amplitude, so ask someone with that role if you lack it. Copy the value the moment it appears. If it gets lost, generate another secret key to replace it.